**Example prompt for a theory-of-change diagram in Claude**

This prompt asks Claude to draw a theory of change in chat, meaning a program's causal chain shown as boxes joined by clickable arrows:

"I run a youth mentoring program. We pair high schoolers with adult mentors for weekly meetings over a year, and the goal is higher graduation rates. Show me our theory of change, and I want to be able to click the arrows between boxes to see what assumption each one is riding on. Where are the weak links?"

Claude responds with a chain that runs from inputs to graduation rates.